**"A draft 30-day action plan for each"**

"A draft 30-day action plan for each" is the part of the recommended Claude Cowork engagement survey prompt that asks for an action per theme. Claude pairs each of the top three themes in the one-page People brief with a proposed plan covering 30 days. The effect is a readout that a leader can commit to in the meeting, instead of a finding to file.